A travel startup has built its itinerary assistant on Claude Managed Agents. The team now wants the assistant to open hotel booking sites, pick dates, and step through reservation forms, and they plan to attach the capability to the existing agent.

The capability that matches is the browser use tool, which lets Claude navigate, read, and interact with webpages. It isn't currently available in Claude Managed Agents, so that plan won't work as drawn.

The supported route is the Messages API. The team adds one entry to the `tools` array of a request:

```python
tools=[{"type": "browser_toolset_20260801"}]
```

Their own application then runs the browser, executes each call that Claude makes, and sends the results back in the following request. This booking step lives in the startup's code, since the tool is a client toolset and Anthropic runs none of the browser actions.